**Q: Updating a Claude telemetry destination: full object required, or partial?**

Partial. The beta Claude API endpoint `POST /v1/organizations/telemetry_destinations/{destination_id}` needs at least one field, chosen from `display_name`, `endpoint_url`, `headers`, `state`, `traces` and `workspaces`. Fields you omit keep their stored values, so renaming a destination (your organization's OpenTelemetry export target) takes only this body:

```json
{"display_name": "Staging collector"}
```

One exception matters. The registered headers, which are sent with every delivery, don't survive a change of the endpoint's hostname or port. If your update gives `endpoint_url` a new hostname or port, the API removes those headers even though you left `headers` out of the request, so include the new endpoint's headers in that same call.